`status` and `version` describe an organization's Claude Desktop deployment configuration after an update, in the `claude_desktop_deployment_configuration_updated` activity of Anthropic's Compliance API (`GET /v1/compliance/activities`). `status` is `"active"`, `"disabled"` or `"unspecified"`, where active means the configuration is delivered to members' desktop apps. `version` is a number that begins at 1 and goes up by one every time the configuration's content or its status changes.